Ingrid, a technical writer, reviews her team's Claude Code onboarding guide whenever its text changes. A developer wrote her a notifier that compares before-and-after fingerprints of the content, and it crashes on some records because one fingerprint is empty.

Those empty values are expected. The `claude_code_team_onboarding_guide_updated` activity in the Claude Compliance API feed (`GET /v1/compliance/activities`) has two optional checksum fields for the guide content:

- `previous_checksum`: the checksum before the change, null when the guide did not exist
- `new_checksum`: the checksum after the change, null when the guide was deleted

The notifier should compare the two only when both have values. For the remaining records it can read the required `action` field (`"created"`, `"updated"`, `"deleted"` or `"unspecified"`) to tell Ingrid what happened to the guide.